**Q: I'd love my slash command to greet people the first time they use it and then never bother them again. How does it know it's the first time?**

It looks for a marker file. The marketplace-considerations reference in plugin-dev's command-development skill (anthropics/claude-plugins-official) gives a first-run template whose frontmatter sets `allowed-tools: Read, Write` and which opens with this test:

```bash
if [ ! -f ".claude/command-initialized" ]; then
```

When `.claude/command-initialized` doesn't exist, the template welcomes the user and briefly explains what the command does. It then offers a quick start with three items, where `/command` stands for the command's name: basic usage (`/command [arg]`), help (`/command help`) and examples (`/command examples`). Setup notes follow, the command creates the initialization marker, and it proceeds with the user's request. When the marker is already present, the welcome is skipped and normal execution runs.